Two different needs lead to the same starting point in Anthropic's documentation. One developer wants to learn a technique such as XML structuring or role prompting, and another wants tuning guidance specific to one of Claude's latest models. Both should open the living reference for prompting Claude, found at platform.claude.com/docs/en/build-with-claude/prompt-engineering/claude-prompting-best-practices and titled "Prompting best practices."